**Q: I'm reading a Claude Managed Agents agent with Anthropic's Terraform provider. I assume a custom tool's input schema comes back as a nested object whose fields I can walk through, like its permission policy. Is that right?**

No, it comes back as a string. In the `anthropic_beta_agent` data source of the `anthropics/anthropic` provider, `tools.custom.input_schema` has the type String. Its content is the JSON Schema for the custom tool's input parameters, but the provider defines no nested attributes for it. The neighbouring attribute `tools.custom.permission_policy` is different: that one is a nested attributes object with its own schema. Like the rest of `tools.custom`, `input_schema` is read-only.